**How to work through the output of `/written-consent`**

The `/written-consent` skill in the corporate-legal plugin of Anthropic's claude-for-legal repository drafts unanimous written consents, by which a board or committee approves an action without meeting. Its output step, Step 5, yields four items: a complete consent draft ready to review and circulate, a signatory checklist, review prompts, and a pre-execution note placed ahead of the draft.

**1. Confirm who must sign.** The signatory checklist lists the signatories required for unanimous consent. Their names come from the board composition in `~/.claude/plugins/config/claude-for-legal/corporate-legal/CLAUDE.md`.

**2. Read the checklist's two remaining entries.** Conflict disclosures show either none, or a director with a disclosed interest together with a prompt to confirm whether recusal or disclosure is appropriate. The state-law notice entry gives the confirmed rule for the state of incorporation or is marked to confirm.

**3. Run the review prompts.** They appear in this form, beneath a work-product header:

```
BEFORE CIRCULATING — check:
□ Resolution language precisely describes the action (no vague approvals)
□ Correct effective date
□ All required exhibits attached and referenced
□ Authorised signatories named correctly
□ Any director conflicts disclosed or resolved
□ For major actions: outside counsel has reviewed
```

**4. Send the consent outside the skill.** The skill does not circulate anything. An attorney reviews the output and sends it through their own process.

**5. Track signatures separately.** Returned signatures are not followed by the skill either. The checklist serves as a starting point, and tracking is done manually or through your document management process.